**Q: Desktop app, no server, public client for signing in with Claude. Can it have Linked billing?**

It can't. Only a confidential client can add Linked billing. A confidential client is the OAuth app type for a product with a back end, a server that you run, which authenticates the app with a client secret or with a signed JWT known as a client assertion (`private_key_jwt`). A public client, the type for desktop, mobile, and CLI apps without a back end, sends no credential and isn't eligible. If you need Linked billing, the app needs a back end and the confidential client type, which you choose as the **Authentication mode** when creating the app in the Claude Console. Signing in with Claude is currently a Beta Service.